**Format of `system` in the Amazon Bedrock `converse` call**

The `system` parameter of `converse` expects a list of dictionaries, each with a `"text"` key. When a system prompt (the role instructions for Claude) is stored in a Python variable named `system_prompt`, the value to pass is `[{"text": system_prompt}]`, a list that contains one dictionary:

```python
response = client.converse(
    modelId=model_id, 
    messages=messages, 
    system=[{"text": system_prompt}]
)
```

Here `model_id` identifies the Claude model and `messages` is the conversation.